A small business's cash forecast can be undermined by a customer who pays late, a payroll date that arrives before enough cash does, a payment history too short to model, or data that came only from an uploaded CSV. Each case has its own flag: late-payer risk, payroll crunch, thin data warning and no-connector warning. With thin history, such as only 2 payments on record, the confidence band falls back to ±30%. CSV-only runs lack real-time accounts payable and recurring cost data and carry wider bands than normal. These four flags come from the cash-flow-snapshot skill in Anthropic's small-business plugin.